**Pairing session: adding Agent Skills to a Go client that already reuses containers**

Mara's Go service called the Claude Messages API with code execution and kept files between turns. She had just added the `pptx` Agent Skill and asked Theo about the follow-up request.

**Mara:** Until now I passed the container id with `OfString`. Do I keep doing that?

**Theo:** Not with skills. In the Anthropic Go SDK, `Container` is an `anthropic.MessageCreateParamsContainerUnion`. `OfString` is for passing an id back when no skills are in use, for instance on a `pause_turn` continuation or to keep files across requests. `OfContainers` loads skills, and on later requests it holds the container's `ID` beside the same `Skills`.

**Mara:** Is either one beta?

**Theo:** Neither. Both go on `client.Messages.New`.

**Mara:** So for "Add a fourth slide" I send only the id?

**Theo:** You resend the skills list and the code execution tool too, and the history: the first user message, `response.ToParam()`, then the new message. Guard the id, because `response.Container.ID` is `""` when the response has no container.

```go
next := anthropic.MessageNewParams{
    Model:     "claude-opus-5-6",
    MaxTokens: 16000,
    Container: anthropic.MessageCreateParamsContainerUnion{
        OfContainers: &anthropic.ContainerParams{Skills: skills},
    },
    Tools: []anthropic.ToolUnionParam{
        {OfCodeExecutionTool20260521: &anthropic.CodeExecutionTool20260521Param{}},
    },
    Messages: []anthropic.MessageParam{
        firstUserMessage,
        response.ToParam(),
        anthropic.NewUserMessage(anthropic.NewTextBlock("Add a fourth slide")),
    },
}
if response.Container.ID != "" {
    next.Container.OfContainers.ID = anthropic.String(response.Container.ID)
}
```

In Mara's code, `skills` is the `[]anthropic.SkillParams` slice from the first request, and `firstUserMessage` is that request's original `anthropic.MessageParam`.